**Fields of a `tool_use` block (Claude Messages API)**

A `tool_use` content block has an `id` matching `^[a-zA-Z0-9_-]+$`, an `input` map, and a `name` of 1 to 200 characters. Its optional fields are `cache_control`, `caller` and `toolset_name`. When the tool is a member of a toolset, `toolset_name` gives the toolset family it belongs to, in 1 to 64 characters matching `^[a-zA-Z0-9_-]+$`.

```json
{
  "type": "tool_use",
  "id": "example_id_1",
  "name": "get_weather",
  "input": {"city": "Lisbon"}
}
```